**I'd love for my MCP server to show a form or a little chart in the conversation instead of plain text. Does MCP Server Dev help with that, and where does the UI appear?**

It does, through the `build-mcp-app` skill. This skill in the MCP Server Dev plugin for Claude adds interactive UI capabilities to an MCP (Model Context Protocol) server. The kinds of UI include form widgets, searchable pickers, confirmation dialogs, charts, and status displays that update live. They render directly in the chat, inside sandboxed iframes. Widget templates and iframe sandbox constraints are among the topics covered by the reference files that come with the plugin's skills.